Snow reports, lift schedules, and staffing rosters all flow into a ski resort's morning-briefing agent. Its developer planned to rewrite the prompt on every request with a line such as "tokens left: 41,000" so the agent could pace itself.

Task budgets, in beta on the Claude API, make that rewrite unnecessary. Once a request includes `task_budget` in `output_config` and the `task-budgets-2026-03-13` header, the server injects a budget-countdown marker throughout the conversation. The marker shows `claude-opus-5-6` how many tokens remain in the current agentic loop, which is everything it does in response to one user message without tool results.

The figure updates as the model generates thinking, tool calls, and output, and also as it processes tool results, so reading a long roster moves it too. Only the model receives the marker; API responses do not report the remainder.